**Memory in ordinary chats**

*Last I checked, Claude Desktop on 3P only used memory in chats inside a project. Now it's remembering things in a plain chat. Did that change?*

It depends on your version. In Claude Desktop on third-party (3P) version 20.3155.0 or later, Claude can read and update memory in Chat. It uses your memory in a conversation outside a project and the project's memory in a conversation inside one. Before 20.3155.0, Claude uses memory only in conversations inside a project, and that limit also holds in Claude for Government.

In version 20.10192.0 or later, except in Claude for Government, Claude can by default also read your memory inside a project and a project's memory outside it, without changing those notes. In a project chat, it reads only the project's memory.